A tutoring company wants Claude to answer from its own course material and never pull in web pages. The lead developer currently enforces this in code review, hunting for any teammate's request that lets Claude retrieve a URL.

An organization admin can settle it in one place by turning off web fetch on the **Capabilities** page of the Claude Console (`https://platform.claude.com/settings/capabilities`), an option added October 20, 2026. The effect depends on where the tool is used:

- **Messages API:** a request that includes the web fetch tool fails with a 400 error.
- **Claude Managed Agents:** `web_fetch` calls in a session return an error result to the agent.

Teammates should remove the tool from Messages API requests before the switch, or those requests will fail. If the company later wants a few reference sites, admins can turn web fetch on and set allowed or blocked domains on the same page.